**Worked Example: Billing a New Client with Qonto MCP**

Suppose a small business has connected Qonto MCP, which brings a Qonto business account into Claude, and wants to bill a new customer. The steps below match each task to a tool named in the Qonto plugin's Claude marketplace listing, going by the tool names.

1. The customer is not yet on record, so the matching tool is `create_client`. The listing also names `get_client` and `delete_client`.
2. The item being sold is added with `create_product`.
3. A quote goes out through `create_quote`. If it is no longer wanted, `delete_quote` is the listed tool for removing it.
4. The customer accepts, and the invoice is issued with `create_client_invoice`. Afterward, `get_client_invoice` retrieves it, `change_client_invoice_status` changes its status, and `delete_client_invoice` deletes it.
5. Should a credit note be needed, the listed tools are `create_credit_note` and `get_credit_note`.
6. To look at the money side, the user asks Claude to browse the account. With Qonto MCP connected, Claude can browse transactions, statements, and bank accounts.

Other listed tools sit outside this sequence. For invoices from suppliers there is `change_supplier_invoice_status`. For attachments there is `get_attachment`. The tools for teams and memberships include `create_team`, `create_membership`, and `get_authenticated_membership`.